**`-p` and `--output-format json` on the Claude Code CLI**

The `-p` flag and `--output-format json` are the two Claude Code CLI options for driving Claude Code's agent loop from another program. Your code runs the CLI as a subprocess and passes both of them. This approach is meant for languages other than Python and TypeScript, because those two are the languages in which the Claude Agent SDK is programmable.